Before approving a sprint, an engineering manager named Tomasz needs a checklist. His team wants Claude inside a watch companion app through Apple's Foundation Models framework, and he has to know which machines, devices and accounts to prepare.

The Swift package for this is `ClaudeForFoundationModels` (Claude for Foundation Models), and it has three requirements:

- iOS 27, macOS 27, visionOS 27 or watchOS 27 (beta), the releases whose Foundation Models framework supports server-side language models.
- Xcode 27 (beta).
- A credential: an App Attest client ID from the Anthropic console, or an API key for simulator development.

Tomasz should also plan for change. The package is in beta, because it targets the Foundation Models server-side language model API introduced in the OS 27 betas, and its APIs may change before general availability.